The Input tokens lever of `/claude-api latency-optimize` applies when a developer asks whether a Claude API prompt itself can be shorter or cleaner. An answer under this lever is specific to the code at hand and has three parts: what the prompt currently holds, what could be taken out, and which part of the wait a shorter prompt moves. Any removal suggested this way stays a proposal until an eval shows quality held and a measurement shows the wait fell.